After a database migration, a recipe-planning service for catering firms starts getting `400` errors from Claude Models on Google Cloud (Google managed). The prompts haven't changed. The engineer notices that the migration truncated the column holding the identifier that says which caterer a request is for.

That column stores user profile IDs, which attribute requests to end customers. On this platform the ID travels in the `anthropic-user-profile-id` header and not in the request body. With an SDK client such as `AnthropicVertex`, the client sends the header from its user profile argument. The Google managed platform rejects a request with a `400` when the ID is malformed, so a damaged value is worth checking first. The fix is to restore the exact IDs of the user profiles that the service created and send those, from the Google Cloud projects it linked.